**Q: What does an AI actually have to be good at to pull registry data from charts the way a human specialist does?**

Hannah Glaser of Carta Healthcare named four abilities in Anthropic's April 8, 2026 article. She said the system needs to understand what a trained clinical abstractor understands: "how to read clinical language in context, weigh conflicting evidence across documents, apply temporal logic relative to specific procedure dates, and handle ambiguity." An abstractor is the specialist who turns patient records into registry-ready data. The article shows why reasoning matters with a cardiac example: three abstractors can review the same case and reach different but defensible answers when physician notes point one way and imaging studies point another. The right answer requires weighing both.